An organization developer on Claude Platform who wants a service account in a particular workspace first needs the Workspace Admin role there. An organization admin qualifies already, while a Workspace Admin who holds neither organization role does not. The work happens at `platform.claude.com/keys/service-accounts` in the Claude Console, where a workspace filter reveals which accounts a workspace has. From the account's menu or its own page, the option to select is **Add to workspace**.